**From Foundry to Bedrock: one beta feature**

Microsoft Foundry users, Amazon Bedrock users (bedrock-runtime included) and those on Claude Platform on AWS can all have tool results or thinking blocks cleared from long Claude conversations. So can users of Claude Models on Google Cloud, whether Anthropic managed or Google managed, and developers calling the Claude API directly. On each of these the capability is in beta, and its name is context editing.